`response_inclusion` is an optional parameter on two Claude Messages API tools, `web_search_20260318` and `web_fetch_20260318`. It governs how the tool's result blocks appear in the response when a completed `code_execution` call in the same turn consumed the result. `"full"`, the default, returns the complete content. `"excluded"` drops the nested `server_tool_use` block and its result block entirely, as a pair. Two kinds of result are always returned in full so that they can be sent back on the next turn: those from direct calls, and those from `code_execution` calls that paused before completing.

```json
{
  "type": "web_search_20260318",
  "name": "web_search",
  "response_inclusion": "excluded"
}
```